IP Legal's `infringement-triage` skill assesses possible infringement across four areas of intellectual property (IP): trademark, copyright, patent and trade secret. IP Legal is a plugin in the Claude marketplace, and its listing recommends the skill for questions such as whether someone is infringing the user's IP. The skill returns a flag list with the factors cutting each way, and the listing states that this output is not a finding.